**Q: I maintain an MCP server and want to follow how the Skills extension changes over time. Where are those changes recorded? And what if a change needs the core protocol to move too?**

Changes to the Skills extension (`io.modelcontextprotocol/skills`) are tracked in a decision log at `docs/decisions.md` in the `modelcontextprotocol/ext-skills` GitHub repository:

```
https://github.com/modelcontextprotocol/ext-skills/blob/main/docs/decisions.md
```

The Skills Over MCP Working Group maintains and evolves the extension as part of its specification work, and that log is the record to watch.

Related changes to the core Model Context Protocol (MCP) take another route. The working group proposes them through the SEP process, the same numbered-proposal process that produced SEP-2640, the Final Skills Extension proposal.